**If I connect Claude for Healthcare's FHIR connector to an EHR, it can write to records straight away, right?**

It can't by default. The FHIR connector in Anthropic's Claude for Healthcare plugin, which links Claude to an electronic health record (EHR) system's FHIR endpoint, ships read-only. Its write tools become available only if you explicitly opt in to a write scope at login. Even then, the plugin's README gives a direct warning about those write tools: "do not point them at a production EHR." The plugin as a whole is experimental and provided for evaluation against test or sandbox systems, so write access belongs in those environments.